**Stopping Claude Desktop from fetching updates on the Enterprise plan**

An Enterprise plan owner who wants Claude Desktop (4.29.0 or later) to quit looking for and downloading new versions can arrange it without a device management tool. The result isn't a full version freeze, because a previously downloaded update goes on to install and the app menu still lets users update. The beta control is found in Organization settings > Capabilities, where the owner turns off "Auto-updates."